# Granting a reviewer the permissions to answer EFS review cases

An employee who answers review cases in an Enterprise Frontier Safeguards (EFS) bucket on Amazon S3 gets access through their own IAM policy. The CloudFormation stack that built the bucket needs no change. The relevant folders are `transcripts/` and the four review folders: `review-cases/`, `review-responses/`, `review-summaries/` and `review-notices/`.

| Task | Permission | Limit |
|---|---|---|
| Open files | `s3:GetObject` | Those folders |
| List files | `s3:ListBucket` | `s3:prefix` condition on those folders |
| Decrypt | `kms:Decrypt` | The bucket's key |
| See earlier versions | `s3:GetObjectVersion`, `s3:ListBucketVersions` | Same limits |
| Write responses | `s3:PutObject` | `review-responses/*` |
| Encrypt responses | `kms:GenerateDataKey`, `kms:Decrypt` | The bucket's key |

Keep S3 grants off every other folder. The same KMS key encrypts the files of retained data as well.

The version permissions are useful because a review file that is replaced, deleted or expired remains as a noncurrent version for as many days as the stack's `ReviewExpiryDays` parameter specifies. Summaries are the exception, at 3 days or fewer. A reviewer can thus compare a case with its earlier versions. It also means that an ordinary delete does not remove a response uploaded by mistake; every version of the file has to be deleted for it to go at once.

Responses belong under `review-responses/` and must use the bucket's default encryption. A response encrypted under a different KMS key is unreadable to Anthropic.

On Anthropic's side, the stack's seven roles (always all present, used or not) can read cases and responses, and can write and delete cases, summaries and notices. No role is able to write, alter or delete what the reviewer submits.